**Q: Vendor reviews in the AI policy sweep: what's checked?**

The `policy-monitor` skill of the ai-governance-legal plugin (anthropics/claude-for-legal) covers vendor AI reviews that were signed or approved. From each one, it has Claude extract the vendor added, the data use terms agreed to, and any accepted AI-specific provisions that differ from the standard positions recorded in `~/.claude/plugins/config/claude-for-legal/ai-governance-legal/CLAUDE.md`.

Two kinds of finding are flagged. One is a newly added vendor whose data use terms the AI policy should reference, for example with wording such as "we use third-party AI services and ensure they do not train on our data". The other is an approved deviation from a standard position that the policy implies the company holds.